Claude Platform on AWS carries the MCP connector in beta, for all models, in the Messages API as well as in Managed Agents. The connector gives Claude direct access to remote Model Context Protocol (MCP) servers. A Messages API request on this platform sends either `mcp-client-2026-11-21` or `mcp-client-2025-11-20` as its beta header. A third value, `mcp-client-2026-09-15`, is listed for some other platforms but not for Claude Platform on AWS.